# Decision guide: below-level readers in an ELA differentiation plan

These choices come from the English language arts rules of `k12-lesson-differentiation`, the skill in anthropics/k12-teacher-skills that tiers a lesson for below, at and above grade level.

**Is it a K–5 lesson where the foundational literacy flag applies?** If so, note that in the Differentiation Overview and place the flag in a second note-style `callout` after the Tier Design table. The flag says that students who cannot read the text aloud fluently need decoding/fluency intervention delivered separately, and that comprehension scaffolds will not close their gap. Read-aloud can bridge access while that support is in place but does not replace it. Other grades get only the first callout, a misconception or common-error watch with pattern and teacher prompt in at most 2 sentences per tier that needs one.

**Which framework names the prerequisite?** Use CCSS (Common Core State Standards) if the state uses CCSS or CCSS-aligned standards. When the state is known, draw on its vertical alignment, and footnote any CCSS code used as a proxy for a non-CCSS state. The Overview, at most 3 sentences, gives the approach, confirms the shared text, and names prerequisite and forward standards by code and gist only, because the header already quotes the target standard.

**Is there placement data?** Cite it in Flexible Grouping beside the tier assignments: a writing sample, ORF (oral reading fluency) score or exit ticket. Otherwise record that the default profile was applied. Either way, state that groups are revisable after the formative check.

**What did the exit ticket show?** "Got it" connects to the forward standard or upcoming lesson. "Almost there" calls for a small-group or conferring move on the specific gap. "Needs re-teaching" calls for a specific reteach strategy, with a Tier 2/3 flag if the gap persists.